**I advise several clients on privacy. How does Privacy Legal keep one client's context out of another's work?**

The Privacy Legal plugin on the Claude marketplace handles this with `matter-workspace`, a component intended for multi-client practitioners. It manages matter workspaces, and its listing says that it keeps one client's or engagement's context separate from every other. Five operations are named: you can create a workspace, list the workspaces, switch between them, close one, or detach. The listing marks detach as "practice-level". If you move from one client's engagement to another's, for instance, switch is the operation that fits.